**`thinking` and `effort` in the Claude API**

The `thinking` parameter decides whether Claude reasons in thinking blocks before it gives an answer. The `effort` parameter, set in the Messages API as `output_config.effort`, has a wider scope: it determines how much work goes into the entire response. The two controls meet in adaptive thinking, the mode in which Claude itself determines when and how much to think. In that mode the effort level also shapes how frequently Claude thinks and how deep the thinking goes.